**Asking Claude to open a session in split view**

Split view, the side-by-side session layout in the Claude Desktop Code tab, can be opened by Claude on request. From a local session, ask it to show another local or SSH session, for example by typing "Open auth-fix in split view." This requires Claude Desktop v8.23656.0 or later, and an approval card may appear first. Work that would resume if you opened the session yourself also resumes when Claude opens it, in that session's permission mode. A turn interrupted by quitting Desktop is one example.